Leave every package in place and get in touch with your Anthropic representative if a Windows device fits none of the documented cases for switching Claude Desktop on third-party (3P) from the standard package to the offline package. When several Claude Desktop packages are installed, try one thing first: every user signs out of Windows and back in, launches the app, and quits it through **☰ > File > Exit**. The same advice applies if multiple packages remain when you repeat the listing with `Get-AppxPackage` and `Get-AppxProvisionedPackage`.